**Logging who answered and whether anyone did**

*I want two columns in my log for calls that use `fallbacks`: the model behind the message, and success or failure. I figured I could just log the model I requested.*

Log the response's `model` field instead. With the Claude API's beta refusal fallbacks, a request sent to `claude-fable-5-2` may be re-run on a fallback such as `claude-opus-4-8`, and `model` names whichever one produced the message.

For the second column, use `stop_reason`. The fallback model can itself refuse, so `"refusal"` on the final response means that the whole chain refused.

```bash
echo "$response" | jq -r '.model'
echo "$response" | jq -r '.stop_reason'
```

Here `$response` holds the JSON returned by the Messages API call.